**Q: Hi, new to this. I listed collaborators on a Claude project with the Compliance API and one entry came back with `"user_id": null`. Did I break something?**

Nothing is broken. In the response from the Claude Compliance API's List project collaborators endpoint (`GET /v1/compliance/apps/projects/{project_id}/collaborators`), an entry with `type: "user"` is an individual user who was granted a role on the project. Its `user_id` field normally holds that user's identifier, a tagged ID. The field is typed as string or null, and it is null when the user's account has since been deleted. The entry still has its `granted_at` timestamp and `role`. Make sure your code accepts a null `user_id` before it tries to match the value against a list of people.